# Decision guide: choosing an `ActionContext` method in the Claude Agent SDK email-agent demo

In the email-agent demo of anthropics/claude-agent-sdk-demos, an Action is a one-click chat operation run by a TypeScript handler. Under Actions Specification (v2), the handler receives an `ActionContext`, similar to the demo's `ListenerContext`, which carries the `sessionId` and the methods below.

**You need to find mail.** Use `context.emailAPI`.
- To list the inbox, call `getInbox`, with optional `limit` and `includeRead`.
- With structured criteria, call `searchEmails(criteria)`.
- With a Gmail query string, call `searchWithGmailQuery(query)`.
- With known IDs, call `getEmailsByIds(ids)`, or `getEmailById(id)` for one, and handle its possible `null`.

**You need AI or outside data.** For summarizing or assessing, call `context.callAgent<T>({ prompt, systemPrompt?, tools?, maxTokens? })`, where only `prompt` is required and the result is a `Promise<T>`. For an external API, call `context.fetch(url, options?)` and read the `Response`.

**You need to tell someone.**
- To put text into the chat, choose `addUserMessage`, `addAssistantMessage` or `addSystemMessage` according to the role.
- To raise a notification, use `notify(message, { priority?, type? })`. Priorities are `"low"`, `"normal"` and `"high"`, and types are `"info"`, `"success"`, `"warning"` and `"error"`.
- To write a log line, use `log(message, level?)` with `"info"`, `"warn"` or `"error"`.

```typescript
const summary = await context.callAgent<string>({ prompt: params.prompt });
context.addAssistantMessage(summary);
context.log("Summary posted", "info");
```

**You need an audit record.** Each execution is tracked as an `ActionLogEntry` in `.logs/actions/`. It stores `timestamp`, `instanceId`, `templateId`, `sessionId`, `params`, `result`, `duration` in milliseconds and an optional `error` string.